The Wingify plugin for Claude manages feature flags through tools whose names start with the prefix `fe_`. Seven of them act on the flags themselves:

- `fe_create_feature_flag_tool`
- `fe_create_feature_flag_with_defaults_tool`
- `fe_get_feature_flag_tool`
- `fe_list_feature_flags_tool`
- `fe_update_feature_flag_tool`
- `fe_toggle_feature_flag_tool`
- `fe_delete_feature_flag_tool`

Their names cover creating a flag (one tool plain, one with defaults), getting a single flag, listing flags, updating, toggling and deleting. Wingify is listed in the Claude marketplace.